# Briefing for platform and security teams: agent oversight in GitLab

**Subject.** GitLab offers Claude-powered AI agents through its product on the Claude Marketplace. This briefing collects the claims in GitLab's Claude Marketplace listing that bear on control, review and purchasing.

**What each agent action carries.** Under the heading "Watch every agent's action", the listing says that three things accompany each action an agent takes:

1. an identity
2. a policy path
3. an audit record

The listing gives the reason directly: platform and security teams can then "see, attribute, and control what agents do."

**Where the agents work.** According to the listing, the whole Claude-powered agent offering runs inside the customer's GitLab environment. It operates against the customer's own code and is subject to the customer's own controls.

**Review before release.** A merge request is a proposed change to a codebase that is reviewed before it is merged. GitLab's listing says that AI support is available on merge requests and on code review. It claims that this support lets teams review changes with more context and helps them catch issues earlier, before release.

**Procurement.** GitLab is available to buy through the Claude Marketplace. One condition matters for budgeting: an organization that has an existing Anthropic commitment can apply that commitment to its GitLab purchase. The listing has a "Request to buy" option and invites organizations to contact the team to find the right path for them.